Writing an impact summary for a ride-booking app, Noor finds that the internal pricing service logged many more errors than the public API did. She has to choose which figure tells how many riders were affected.

The `incident-investigate` checklist in Anthropic's claude-tag-oncall plugin says that where in the stack one counts changes the number. A client that retries turns one failed user action into several failed calls further in. Inner-layer error counts therefore overstate impact, which should be measured at the outermost layer, though they accurately describe load on the dependency.

The distortion reverses once a limiter, shedder or breaker trips, since these components turn traffic away. What is observed behind one of them is only what was admitted. To learn what was actually asked for, read the rejected/dropped counter or the client-side attempts.